A stationery shop receives orders as free-text messages such as "one notebook for $4.50". Its Rust backend asks Claude for JSON in the prompt and then slices the reply with string matching.

Structured outputs replace that workaround. With the `schemars` Cargo feature of the Anthropic Rust SDK (beta), `parse()` makes Claude reply with JSON that matches a Rust type and deserializes it. The type derives `serde::Deserialize` and `schemars::JsonSchema`.

```rust
#[derive(serde::Deserialize, schemars::JsonSchema)]
struct Order {
    product: String,
    /// Unit price in dollars
    price: f64,
}

let question = MessageParam::user("Extract the order: one notebook for $4.50");
let params = MessageCreateParams::builder()
    .model(Model::ClaudeOpus5_6)
    .max_tokens(1024)
    .messages([question])
    .build();
let reply = client.messages().parse::<Order>(params).await?;
let Order { product, price } = reply.parsed_output?;
```

The typed value comes from the `parsed_output` field, read with `?`, leaving the shop with a `String` and an `f64`.